Suspecting an issuer mismatch behind a `401 authentication_error` from a Workload Identity Federation exchange, you need to see what the JWT actually claims. Anthropic denies the token unless its issuer string equals the registered one in every byte, scheme and trailing slash included. This command decodes the payload of the token in `$JWT` and prints only the issuer:

```bash
jq -rR 'split(".")[1] | gsub("-";"+") | gsub("_";"/") | @base64d | fromjson | .iss' <<< "$JWT"
```

The printed `iss` value is what must match the issuer's `issuer_url`.